A furniture marketplace uses the Claude API to rewrite seller listings and has an eval, a scored set of sample listings. The developer wants a safe route to a cheaper setup. The stepping-down method moves one notch at a time against that eval:

1. Sweep effort downward on the current model.
2. If `low` passes the eval, drop one model tier.
3. Confirm which parameters and effort levels that tier supports.
4. Reset effort to that tier's default.
5. Sweep down again from there.

The reset must not be a hardcoded level, because the default and the supported range vary by model. A tier without `effort` support is evaluated at its single default only. Once no cheaper tier exists, the lever is exhausted, and the developer should report that instead of inventing another step.